Passing the security controls shown for a Claude Enterprise organization does not certify that organization or guarantee its compliance with a law or standard. What the controls reflect is Anthropic's configuration best practices, offered as guidance. Anthropic attaches this caveat to Security Center, describing it as "not a certification or a guarantee of compliance with any law or standard."